Priya builds a storefront on a remote machine that she reaches with `ssh devbox`. She works on it through an SSH session in Claude Desktop, and the dev server is running on port 3000 over there. When she types `localhost:3000` into her laptop's browser, the site doesn't load.

She needs a port forward that she starts herself. Claude Desktop leaves port forwarding off on its connection to the remote machine, so the tunnel has to come from a terminal on her own computer:

```bash
ssh -N -L 3000:localhost:3000 devbox
```

Silence is normal here, because the command prints nothing once it has connected. Priya leaves that terminal running and opens `http://localhost:3000` in her browser to see the remote dev server.